**We're shutting down one of two Kubernetes clusters that serve the same MCP tunnel in Claude Enterprise. Should I follow the tunnel removal steps on the old cluster?**

No. Full removal is permanent and includes archiving the tunnel, which disconnects its clusters and hosts, so the surviving cluster would be cut off too. When another cluster or host keeps serving the tunnel, follow the procedure to remove one cluster or host.

A second situation also rules out the full removal procedure. If you suspect a compromise, follow the procedure for responding to a compromised MCP tunnel instead. The four-step removal (remove the connectors, stop the stack, archive the tunnel, delete the credentials) is for getting rid of the tunnel entirely.